# Briefing: work endpoints in the beta Environments API

**Where they sit.** In the Claude platform's beta Environments API, the work endpoints are nested under a single environment. The parent path is `/v1/environments/{environment_id}`, where `GET` retrieves a specific environment by ID and `POST` updates its configuration. The work endpoints extend that path with `/work`, and those that concern one work item add its ID, `{work_id}`.

**Three of the endpoints.**

```
GET  /v1/environments/{environment_id}/work/{work_id}      Get Work Item
GET  /v1/environments/{environment_id}/work/poll           Poll for Work
POST /v1/environments/{environment_id}/work/{work_id}/ack  Acknowledge Work
```

**Get Work Item** returns detailed information about one specific work item. It needs both the environment's ID and the work item's ID.

**Poll for Work and Acknowledge Work** exist to orchestrate sessions with self-hosted sandbox environments. The SDKs and the CLI provide a pre-built environment worker, and that worker calls these endpoints automatically. They appear in the API documentation for reference, and developers do not need to invoke them directly.

**Reading the paths.** Polling is a `GET` with no work item ID: it ends in the fixed word `poll`. Acknowledging is a `POST` that names a particular work item and ends in `ack`. Retrieving a work item's details is a `GET` that ends at `{work_id}`.

**For developers.** A team running the pre-built environment worker with a self-hosted sandbox environment has no need to write its own polling or acknowledgment calls.